**Q: Using Claude on Amazon Bedrock. Can I accept the Platform Zero Data Retention terms today and start moving eligible customers over?**

Contact your Anthropic account team first. On any cloud platform, Bedrock included, they might have to set up access before you accept the terms, so that conversation comes ahead of acceptance.

After accepting, wait for the account team to confirm that zero data retention (ZDR) is on for that platform. Until you have the confirmation, don't count on ZDR there and don't shift eligible end customers' traffic to it.

Bedrock has one possible extra step: you might also need to opt in at AWS once the terms are accepted.